A clinical supply manager at a small biotech needs the study plan to follow the product from the loading dock to its final disposal. In the clinical-trial-protocol skill from Anthropic's anthropics/healthcare repository, that job belongs to protocol Section 6.3, "Preparation/Handling/Storage/Accountability", which has a target length of 100 lines. Claude is told to cover six topics there: acquisition, storage requirements, preparation instructions, handling precautions, dispensing and accountability, and expiration and stability. Acquisition answers the manager's first concern, how the product reaches each site. It states how the intervention is obtained, whether the sponsor provides it, it comes from a commercial source, or the pharmacy procures it. It also describes shipping, including temperature control or special handling, and the pharmacy's procedures for verifying receipt. Section 6.3 is written during Step 3 of the skill, which produces Sections 6-7.